The personal-data file of Anthropic's small-business plugin, `small-business/shared/personal-data.md`, confines per-person pay to payroll and tax outputs. Per-person pay means rate, hours, gross, net and deductions. The outputs allowed to show it are those of `payroll-prep`, `plan-payroll` and `tax-season-organizer`, plus the journal lines in `month-end-prep`. It never appears in a brief, a pulse, a hiring output or a customer-facing draft.